Revealed, an account intelligence layer for healthcare and life sciences selling, is used by Sales, Marketing, and RevOps teams, according to its Claude marketplace listing. The listing names four jobs that those teams do with it: running daily triage, preparing for meetings, prioritizing accounts, and grounding outreach in what it calls "a real, recent signal."